**What a streaming caller gets when fallback models fail**

A failure on one fallback model doesn't end the recovery of a refused Claude stream. The following entry in the fallback list takes its turn, and the fallback credit token passes to it. After the last entry has failed too, what comes back to the caller is the refusal. This is the streaming behavior of the Claude SDKs' beta client-side refusal fallback middleware, called `BetaRefusalFallbackHandler` in C#.